**I treat any `compaction` block as proof that the history was summarized, so my code deletes the earlier turns right away. Any reason that's wrong?**

Yes: the block can arrive without a summary. In threshold compaction on the Claude Messages API (beta `compact-2026-01-12`), when no summary is generated the block's `content` is `null` (`None` in the Python SDK). The API ignores such a block and compacts nothing, so the original messages are still the conversation, and you must keep them. Check `content` before deleting anything. With `pause_after_compaction` enabled, the API pauses even when it wrote no summary, so a pause is not proof either. If you use async tools, deleting earlier messages can be unsafe even with a real summary.